The finance sheet for a crime fiction research assistant budgets two model charges for every turn after a conversation is first handed to a backup. Actual bills come in lower.

Sticky routing, part of Claude API server-side fallback (beta header `server-side-fallback-2026-07-01`), explains the gap. After a fallback model answers, later requests of that conversation go straight to it. The requested model doesn't run and isn't billed, and the turn counts only against the fallback model's rate limits. A request qualifies when it sets `fallbacks`, names the same model, and starts with the same `system`, `tools` and messages. Such a turn has no `fallback` block; `usage.iterations` shows `fallback_message` and no entry for the requested model.

The routing is best effort, and the requested model can run again at any time. The budget can expect the saving often but shouldn't assume it on every turn.